`high` is the default effort level for Claude Fable 5.2 on the Claude API, and it is also the recommended place to start. Effort governs how much the model thinks, how many tool calls it makes, and how much time and how many tokens a turn takes. Depending on the use case, move up or down from `high`, and let results on your own evals decide the direction.